A developer at a real estate firm has built an assistant on the Claude API that drafts listing packets. Every request carries the same long block of house rules and a few pasted helper scripts, and the prompt has become hard to maintain.

Agent Skills fit this problem. A Skill is an organized folder of instructions, scripts, and resources that extends what Claude can do, so the rules and scripts can live together as one package. The Claude API supports two kinds. Pre-built Skills, maintained by Anthropic, have the IDs `pptx`, `xlsx`, `docx`, and `pdf`. Custom Skills are folders that a developer uploads through the Skills API.

The firm can upload its listing rules as a custom Skill, then name it in the `container` parameter of a Messages API request. That request also needs the code execution tool in its `tools` array.